# Review of a draft Claude Code policy for Claude Enterprise

An IT admin submitted this list of managed settings for a team leaving Claude Console (API) for Claude Enterprise. It is a planning list, written before entry into the admin UI.

```text
Deny rules:   Bash(curl:*)
              Read(.env)
MCP servers:  allowedMcpServers
Sandbox:      sandbox.enabled
Rollout:      push with Jamf, as we did on Console
```

**Deny rules.** `Bash(curl:*)` blocks that bash command and `Read(.env)` keeps Claude Code from reading that file. The team also wanted `sudo` blocked and its secrets folder protected, so add `Bash(sudo:*)` and `Read(./secrets/**)`.

**MCP servers.** `allowedMcpServers` and its counterpart `deniedMcpServers` control which MCP (Model Context Protocol) servers Claude Code may use. Deploying pre-approved servers across the whole organization is a separate job, handled by `managed-mcp.json`. The draft omits it, so add it if approved servers should be rolled out to everyone.

**Modes.** `sandbox.enabled` forces sandbox mode. The draft says nothing about the `--dangerously-skip-permissions` flag or auto mode. These two settings turn them off:

```text
permissions.disableBypassPermissionsMode: disable
disableAutoMode: disable
```

The first line disables the flag and the second disables auto mode.

**Rollout.** Pushing settings with Jamf was necessary on Console, which has no native UI for these policies and relies on mobile device management (Jamf, Intune) or config management (Ansible, Puppet and similar). Claude Enterprise has a native UI for setting the `managed-settings.json` allow/deny rules that govern Claude Code's tools, so these tool, file and MCP policies can be enforced without MDM.